# Upgrade checklist for developers and script owners: Claude Desktop v5.1231.0

Work through these items if you maintain hooks, helper scripts, MCP servers or repositories used with Claude Desktop. All four changes shipped in v5.1231.0 on 2026-11-10.

- [ ] **Google Cloud credentials.** If your deployment uses Sign in with Google on Vertex AI, find every hook, local MCP server and Code tab command that calls Google Cloud. These began to need each person's own Google Cloud credentials on that computer, which this command can provide:

  ```bash
  gcloud auth application-default login
  ```

- [ ] **Paths in helper scripts.** On third-party deployments, the four kinds of helper set in managed configuration (credential, client-secret, headers and environment) were given a new starting directory. It is `/` on macOS and Linux and `System32` on Windows. Any helper that reads or writes a file by a relative path must switch to the full path.

- [ ] **Base branches.** On third-party deployments, making a worktree for a Code session stopped triggering a background update of the checked-out base branch. Update that branch by hand:

  ```bash
  git pull
  ```

- [ ] **MCP servers added in the app.** In Code sessions on the computer, these servers, desktop extensions among them, became subject to the MCP allow list, deny list and plugins-only setting in an administrator's Claude Code managed settings. If a server you added is missing from a session, open the session's MCP list, which says which servers are kept out.